`zoom_events:write:file_upload` is the granular OAuth scope for the Files group of the Zoom Events API, and it also comes as `zoom_events:write:file_upload:admin`. The group holds three endpoints: "Initiate and complete the multipart file upload", "Upload events multipart files" and "Upload events file". All three list this same pair of scopes, according to the granular scopes reference of the partner-built Zoom plugin in Anthropic's knowledge-work-plugins GitHub repository.

```
zoom_events:write:file_upload
zoom_events:write:file_upload:admin
```